**Q: So my Zoom Video SDK capture code does a fresh `new` for the RGB output on each frame. Is there a better pattern?**

Pre-allocate instead. A performance tip in the partner-built Zoom plugin's raw capture guide (anthropics/knowledge-work-plugins) keeps the RGB buffer as a member of your `IZoomVideoSDKRawDataPipeDelegate`, the object that receives frames. The buffer needs width × height × 3 bytes, and it is reallocated only when that required size changes rather than on every frame.

```cpp
class OptimizedCapture : public IZoomVideoSDKRawDataPipeDelegate {
    unsigned char* m_rgbBuffer = nullptr;
    int m_bufferSize = 0;

    void onRawDataFrameReceived(YUVRawDataI420* data) override {
        int size = data->GetStreamWidth() * data->GetStreamHeight() * 3;
        if (size != m_bufferSize) {
            delete[] m_rgbBuffer;
            m_rgbBuffer = new unsigned char[size];
            m_bufferSize = size;
        }
    }
};
```